**Who decides when a vendor swaps a part**

When a vendor swaps in a compatible capacitor, updating the order and saying nothing takes away a choice that belongs to the business owner. The new part number ends up on a customer's equipment, which can sometimes raise a warranty question. The owner should hear about the swap, see both part numbers, learn how rejecting it would affect how long stock lasts, and make the decision. This guidance for Claude is one of the gotchas in inventory-planner, a skill in Anthropic's small-business plugin.